Deployment of an MCP tunnel stack on Claude Platform (research preview) assumes several things are ready. The stack, cloudflared plus Anthropic's proxy, runs on a Kubernetes cluster or on a VM with Docker and Docker Compose. At least one Model Context Protocol (MCP) server must be running in your private network. You also need an authentication method for the Tunnels API, the required outbound connectivity, and a tunnel, which can come from the Claude Console, the API, or the Helm chart's setup hook during install.